The SPIFFE ID is the identity that Idira Secure Workload Access (SWA) assigns and that a Workload Identity Federation rule matches before the Claude API grants access. Which ID counts depends on who fetches the JWT-SVID (the short-lived token carrying the ID). With spiffe-helper, SWA identifies spiffe-helper itself. With a token provider, a function in the application that the Anthropic SDK calls, the rule has to match the ID of the workload. These two IDs are not always the same.